Helen administers Claude for a publishing house on Claude Enterprise. Her internal admin panel is written in PHP, and she would like it to control how Claude replies in particular Slack channels and to show how much staff use it there.

The Claude Tag support in the Anthropic PHP SDK covers both, across two releases. Version 1.3.0, released on 2026-10-23, added the Claude Tag endpoints, which are for Claude Enterprise organizations. Version 1.8.0 followed on 2026-11-10 with two additions: `reply_mode` in the Claude Tag Slack channel settings, and Claude Tag metrics in the analytics summaries report and the analytics users report.

With 1.3.0 through 1.7.0 her panel would have the endpoints but lack `reply_mode` and those metrics. Helen should install 1.8.0 or later, set `reply_mode` in the channel settings, and read the metrics from the two reports.